In a music-library tagging agent, the developer added an alert for plans that get cut short, and it has never fired. She has not yet put a limit on the planning model.

The Claude advisor tool (beta, header `advisor-tool-2026-03-01`) has an executor model consult a stronger advisor model. It reports truncation in two ways, and both appear only when `max_tokens` is set on the `advisor_20260301` tool definition in the Messages API.

First, the result block carries `stop_reason: "max_tokens"`. Second, the API appends a marker to the advice text that names the configured cap:

```text
[Advisor output truncated at max_tokens=2048.]
```

The executor gets that notice in its own context. When the advisor returns a plaintext `advisor_result`, her client code can read the marker too. After she sets the cap, the alert should check `stop_reason`, which is present on both result variants.